A federation issuer, a federation rule and a JWT-SVID are the pieces that authenticate a SPIRE workload to the Claude API under Workload Identity Federation. The issuer is the trust domain's OIDC discovery URL, registered with Anthropic. The rule is written to match the workload's SPIFFE ID, its `spiffe://<trust-domain>/<path>` identity URI. The JWT-SVID is the signed token holding that identity, and the workload presents it to Anthropic's token-exchange endpoint.